Farah runs a small cooking-class startup and codes its site herself. Her instructor can enter the call, but the page stays blank where his own camera picture should appear.

The Next.js Video SDK example in the Zoom plugin for Claude, in Anthropic's knowledge-work-plugins repository, shows the local user's video with four actions: start the camera, look up the current user, attach that user's video, and append the returned element to a container div.

```tsx
const startVideo = async () => {
  if (!stream || !client) return;
  await stream.startVideo();
  const currentUser = client.getCurrentUserInfo();
  const element = await stream.attachVideo(
    currentUser.userId,
    VideoQuality.Video_360P
  );
  containerRef.current?.appendChild(element);
};
```

`stream` is the media stream obtained after joining the session, and `containerRef` points to `<div ref={containerRef} />`. `VideoQuality.Video_360P` sets the quality. Farah should check that her code appends the element that `attachVideo` returns.